Authentication for a shopping or merchant agent, along with the memory controls owed to its users, is something the deployment has to wire. A list of these items is kept in `docs/safety.md` in Anthropic's anthropics/commerce-agents repository. That division of responsibility is stated in the README of commerce-builder, the repository's Claude Code plugin.